`/code-review` in Claude Code remembers the effort level you last typed, from `low` through `max`, and reuses it when you type no level, even in a later session. Claude Code announces this with a notice such as `Reusing high effort, the level you typed last time`. Typing another level changes what later runs reuse. A level passed in a non-interactive `-p` run doesn't update the remembered one, and `ultra`, the cloud review, neither uses nor updates it. If you have never typed a level, the review uses the session's current effort.